**Maintainer, in Claude Approvals**

In Claude Approvals, a maintainer is anyone with write access to the GitHub repository. Claude Approvals adds a check named **Claude Approvals** to the pull requests that it evaluates, and that check reports who still has to approve under the repository's policy file, `.claude/approvals.yml`. The maintainer role matters most on a pull request that comes from a fork, because there Approvals can wait for a maintainer to act. A maintainer's two jobs on such a pull request are vouching for a commit and approving the change, and these are separate steps.